Suppressed or inactive Amazon listings can be located and repaired from within Claude, provided the seller approves the fixes. The Amazon Selling Partner plugin, currently in beta on the Claude marketplace, offers a slash command for this, described as "Find your suppressed/inactive listings and fix them (with your approval)". The command is `/sp-fix-listing`.